`client.messages.create(..., stream=True)` is the second way to stream a response in the Anthropic Python SDK, next to the `client.messages.stream()` helper. It returns an iterable of the events in the stream. Its memory use is lower than the helper's, most notably because no final message object gets accumulated on your behalf.

```python
from anthropic import Anthropic

client = Anthropic()

events = client.messages.create(
    max_tokens=1024,
    messages=[{"role": "user", "content": "Say hello there!"}],
    model="claude-sonnet-5-6",
    stream=True,
)
for event in events:
    print(event.type)
```